A design studio's office manager, Hana, holds the admin role in its Claude Console organization. Her Python script brings in new staff without trouble, but adding an outside contractor's address returns a 400.

The script creates Admin API invites with the Python SDK (`anthropic>=1.1.0`):

```python
import anthropic

client = anthropic.Anthropic(profile="admin")
INVITE_EMAIL = "new.teammate@example.com"
invite = client.beta.organization.invites.create(email=INVITE_EMAIL, role="user")
print(invite.id, invite.email, invite.role, invite.status, invite.expires_at)
```

Each call sends the recipient a real email containing a sign-up link and records the role they receive on accepting. The returned invite carries `id`, `email`, `role`, `status` (such as `pending`) and `expires_at`.

The 400 matches a known restriction. Some organizations accept invites only to their own email domain, and in those organizations an invite to any other domain returns a 400. When testing, Hana should remember that the email really goes out.